Reading all 1,500 test questions for a home-repair advice bot built on the Claude API would take its maintainer weeks, and she has stalled at question 60. For an eval (a scored test suite) larger than a few hundred items, a per-case LLM auditor does the reading. It makes one isolated model call per case, so N cases cost roughly N cheap-model calls.

Every call sees a single case through three inputs: the case's prompt, its reference (gold) answer, and a description of how the grader decides pass or fail. The audit prompt also sets a high bar for raising an issue:

```
Be conservative - only flag when reasonably confident.

PROMPT:
{prompt}

REFERENCE ANSWER:
{gold}

GRADER BEHAVIOUR:
{grader_description}
```

She adapts the field names to her eval's schema, then collects one structured verdict per case and aggregates them.